**`system:serviceaccount:<namespace>:<name>` as an exact value**

`system:serviceaccount:<namespace>:<name>`, used as `subject_prefix` with no `*` after the `system:serviceaccount:` prefix, pins a Claude API Workload Identity Federation rule to one EKS namespace and one service account. Ending the value with `*` changes it into a prefix match. A form like `system:serviceaccount:inference:*` is appropriate only when every service account in `inference` should map to the same Anthropic service account.

```json
"subject_prefix": "system:serviceaccount:inference:inference-worker"
```